# Worked example: recovering from an archived operator service account

A company offers Linked billing (beta, Claude API), so its customers pay for Claude usage through their own Claude organizations. During a cleanup, an admin archives the app's operator service account, the account that bills those customers. Billing as the app stops. Here is how the team restores it.

**First check.** The engineer confirms that the app's default workspace, where requests with customers' access tokens run, is still active. Had it been archived too, the Claude Console couldn't select a new service account, and the team would have contacted Anthropic support.

**Scheduling.** Every customer must link again, and the person doing it needs the Admin or Billing role at that customer. The team agrees on a time with each one before starting.

**The repair, in order:**

1. Unlink every linked customer in the Console. The team's usual script calls the unlink endpoint, which is no help here because it needs the archived account.
2. Create another service account with its federation rule, which lets the back end call the Claude API as that account. The account must be a member of the default workspace.
3. On the app's **Client authentication** tab, click **Change** under **Operator service account**, pick the new account, and click **Change service account**.
4. Confirm that the back end authenticates as the new account, then wait a few minutes.
5. Have each customer link again with the user profile that they already have.

After each link, the back end stores the new connection ID and OAuth tokens over the earlier values for that customer.